**Q: Claude Desktop on 3P: are API keys and bearer tokens marked as working with the Admin Console like the other Connection settings?**

These four are not. In the configuration reference for Claude Desktop on 3P (third-party), the following keys lack the Admin Console badge, which would mark them as also working with that kind of deployment:

- `inferenceGatewayApiKey` (Gateway API key)
- `inferenceAnthropicApiKey` (Claude API key)
- `inferenceBedrockBearerToken` (AWS bearer token)
- `inferenceAnthropicAwsApiKey` (AWS API key)

That sets them apart from most Connection keys, which do have the badge. For delivery, the general rule applies: a key goes in an MDM profile or the local configuration file, or comes from a bootstrap server, unless a label in its entry says otherwise.